**Q: I keep seeing "Harvest" in the Claude marketplace. What is it, in a nutshell?**

Harvest is a plugin listed in the Claude marketplace. It lets you track time and review projects, budgets and invoices in Harvest without leaving Claude. In practice, the time you record and the project, budget and invoice information you look up are all handled from inside Claude, working against your Harvest account. The marketplace listing sums up the plugin in a single line: "Track time and review projects, budgets and invoices in Harvest without leaving Claude." The same listing page has an "Add to Claude" link.